# Self-test: replacing Admin API keys on Claude Platform

An Admin API key lets a program manage an organization; it can't call Claude. Claude Console organizations use a Console Admin API key, and Claude Enterprise organizations use an Enterprise Admin API key. Answer each exercise before reading its solution.

**1.** A colleague plans to wait for an Enterprise Admin API key to lapse before changing it. How long is the wait?

*Solution:* Endless, since this key doesn't expire. Changing it means creating a new key, switching the program and checking its calls, and then deleting the old key.

**2.** Match each kind of key to the address where a replaced key is deleted.

*Solution:*

| Old key | Delete it at |
| --- | --- |
| Console Admin API key | https://platform.claude.com/keys/admin-keys |
| Enterprise Admin API key | https://claude.ai/admin-settings/api-access |

**3.** A job in a Claude Console organization is already running successfully on its new key. What remains?

*Solution:* One step: remove the old key on the Claude Console's **Admin keys** page.

**4.** How many claude.ai pages does it take to replace an Enterprise key that serves a single organization?

*Solution:* One. The API settings page, reached through **API** under **Organization settings**, holds the **Keys** section for creating the replacement, and the old key is deleted there as well.

**5.** An old key had `read:org_audit`, and its successor is being created under Centralized Management on admin.claude.com. Which scopes should it get?

*Solution:* `read:compliance_activities`, `read:compliance_user_data`, `read:compliance_org_data`, and `read:rbac_groups`. Reading members, invites, or custom roles additionally takes a `read:members` key in each organization.